Marcus, a consultant, signed out of the Claude add-in to troubleshoot a glitch. After signing back in, his Excel and Word chats were there, but his Outlook chats were gone. He asks support to restore them from a backup.

No restore is possible. At a sign-out or an account switch, Claude for M365 deletes Claude for Outlook data from the storage that it is using, and no server keeps a copy to restore it from.

The other apps are treated differently, which is why Marcus saw a partial loss. Conversations in Excel, PowerPoint, and Word are kept, and so are memory notes, the notes Claude saves on the device. Before signing out as a troubleshooting step again, he should copy out anything he needs from his Outlook conversations.